After a historical price lookup, a tax preparer has a figure for one unpriced transaction from November 2020: $0.085 per token. He worries that applying it will change the value of other trades in the same token. In the TRES Finance plugin for Claude Code, prices are applied with `bulkFiatEdit`, a mutation that sets a fiat unit price for an asset over a whole date range. For looked-up prices, the tres-cost-basis skill tells Claude to use the looked-up unit price and to keep the range tight around the transaction, with `startDate` and `endDate` on the same day. This avoids overwriting prices on other transactions. Claude confirms the parameters with him before executing. For a transaction on 2020-11-24, the variables take this form:

```json
{
  "assetClassId": 4272,
  "currency": "USD",
  "startDate": "2020-11-24",
  "endDate": "2020-11-24",
  "unitPrice": 0.085,
  "updateExistingFiat": false
}
```